An environment variable is the best-practice way to inject a Claude API key into an application. In a cloud deployment on a provider such as AWS, GCP, Azure, Vercel or Heroku, the provider's secret management solution can pass the key to the app as an environment variable without inadvertently sharing it. Encrypted secret storage is preferred over dotenv (`.env`) files in cloud environments. Some providers offer several ways to inject variables securely, and each provider's documentation covers the steps.